A restaurant presentation, material for a hospitality brand, a fall campaign, cozy lifestyle content or work about artisan products all match the recommended uses of one theme in the theme-factory skill, which Anthropic publishes in the anthropics/skills GitHub repository. The theme listed as best for those five purposes is Golden Hour, whose palette is described as rich, warm and autumnal.